**Q: How do I deploy the claude-quickstarts Cloudflare Containers demo when I can't get a webhook secret until I have a URL to register?**

Deploy with a placeholder secret and replace it afterward:

```sh
cd cloudflare-containers
npm install
# put the env_... ID into wrangler.toml as ANTHROPIC_ENVIRONMENT_ID
npx wrangler secret put ANTHROPIC_ENVIRONMENT_KEY
npx wrangler secret put ANTHROPIC_WEBHOOK_SECRET    # any placeholder for now
npx wrangler deploy
```

The `env_...` value is the ID of the self-hosted environment created during setup. The deploy command prints the Worker's URL. Register that URL in the Console (Manage -> Webhooks) for the event `session.status_run_started`, in the same workspace as the environment. The Console issues a `whsec_...` secret; run `npx wrangler secret put ANTHROPIC_WEBHOOK_SECRET` again and enter that real value.